**Shoppers who walk away mid-chat**

A garden center runs a plant-advice kiosk, and half the shoppers leave without pressing "Done." The kiosk sends only the newest question and lets the server hold the earlier ones, so the developer has started a script to sweep up abandoned sessions.

With message threads on the Claude API (beta, header `message-threads-2026-08-12`), that cleanup happens automatically. A thread is a conversation that the API keeps for a short time, and it is deleted no more than 1 hour after its last use. Until then it exists only in memory, encrypted under a server-managed key, and never reaches durable storage. The script would have nothing to call anyway, since no API deletes a thread.

The short lifetime doesn't make threads eligible for zero data retention (ZDR). They are not ZDR eligible, although using them does not affect an organization's other ZDR eligible features.